**What is that `.accumulate()` doing in the middle of the line?**

*Inherited a Rust codebase that talks to the Claude API. I understand `create_stream` and `.await`, but there's an extra call wedged between them. Can I delete it?*

Leave it in if the code uses the complete message later. In the Claude API Rust SDK, `accumulate()` tells the stream to build the final message while it hands you events, and that message is what `final_message()` returns. Its place is after `create_stream(params)` and before `.await`:

```rust
let mut stream = client.messages().create_stream(params).accumulate().await?;
```

With that line, one stream serves two purposes: you can read events one by one with `try_next()`, and you can get the assembled message with `stream.final_message().await?`.